**I tried adding a versions segment after a memory's ID in Claude's Memory Stores API. Shouldn't versions hang off the individual memory?**

They sit one level higher. The Claude Memory Stores beta API places memory versions directly under the memory store, at a `memory_versions` path alongside `memories`, so no `{memory_id}` appears in their paths. Two GET endpoints read them:

```
GET /v1/memory_stores/{memory_store_id}/memory_versions
GET /v1/memory_stores/{memory_store_id}/memory_versions/{memory_version_id}
```

The first is List Memory Versions, and its path takes only the store's ID. The second is Retrieve a Memory Version, which fetches a single version and takes the store's ID together with a `{memory_version_id}`.